**Q: I've got a coordinator agent with several agents in its roster. Could I pin just the coordinator to the US and leave the rest alone, or give each its own region?**

Neither arrangement is allowed. In a Claude Managed Agents multiagent roster (beta header `managed-agents-2026-04-01`), the `inference_geo` pin, which sets the geography serving an agent's model requests, must agree across the board. You have two valid configurations:

- The coordinator and every roster member are all set to the same geo, such as `"us"`.
- The coordinator and every roster member all leave `inference_geo` unset.

A pinned coordinator with unpinned members breaks the rule, and so does a mix of `"us"` and `"global"`. The agreement requirement also applies when you override the geography for one session with `agent_with_overrides`.